Sam is a junior developer who wants to try a Claude agent in Linear over the weekend, but his company account doesn't let him register an app, and he isn't an admin there.

The setup guide for the Linear × Claude Managed Agents quickstart explains that Linear OAuth apps are workspace-admin-only. They live at `linear.app/<your-workspace>/settings/api`, reached in the sidebar through Administration → API and then the OAuth Applications section. For someone in Sam's position, the guide suggests a free personal workspace for testing. It says this takes two minutes and avoids installing an experimental agent into production.

When Sam creates the app, the form requires a Developer URL. The field is cosmetic, only a link shown on the consent screen, so any real `https://` URL is fine.